**Four competencies for collaborating with AI**

Professor Joseph Feller (University College Cork) and Professor Rick Dakan (Ringling College of Art and Design) collaborated on research into working effectively with AI. The result names four core skills, each beginning with the letter D, that together help people get the most from tools like Claude. They are Delegation, Description, Discernment and Diligence, and the model that groups them is the 4D Framework for AI Fluency.